**Setting a materiality threshold in the regulatory-legal plugin**

The regulatory-legal plugin in Anthropic's claude-for-legal GitHub repository watches regulatory feeds for a legal team. Its setup skill, `/regulatory-legal:cold-start-interview`, spends Part 2 (3-4 minutes, labeled "the key question") on the materiality threshold: the filter that decides whether a new development appears immediately, in the weekly digest, or not at all. Both `/regulatory-legal:reg-feed-watcher` and the `reg-change-monitor` agent use it, and the skill warns that wrong calibration means "noisy digests you stop reading."

The threshold is built from examples. The user says how urgently they want to hear about each of eight: a final rule, a proposed rule (NPRM) open for comment, an enforcement action against a company in their sector, an enforcement action outside their sector for something they do, a commissioner's speech signaling priorities, an agency blog post, a settlement with no admission of wrongdoing, and new sub-regulatory guidance that is not binding. According to the skill, answers vary widely between companies. One under a consent decree cares about speeches, and one the agency has never heard of can ignore them.

The result goes into the practice profile, the configuration file that the interview writes, following this template:

```markdown
## Materiality threshold

**Always material (alert immediately):**
- Final rule from [specific regulators]
- Enforcement action in our sector
- Anything mentioning [company name]

**Review-worthy (weekly digest):**
- Proposed rules from watched regulators
- Enforcement action outside sector but related to our practices
- New guidance documents

**FYI (monthly roundup or not at all):**
- Speeches, blog posts, academic commentary
- Settlements with no novel theory
```